To get a Sentry issue report on a timer, with no host process left running, a cron schedule can launch an agent session that searches Sentry over MCP, optionally adds a Seer root-cause analysis, and saves the result as `/mnt/session/outputs/TRIAGE_REPORT.md`. That chain of cron, Claude Managed Agents session, Sentry MCP search and report is what the Sentry triage quickstart builds. Its files are in the `managed-agents/sentry` directory of Anthropic's anthropics/claude-quickstarts repository on GitHub.